**I'm filling in `OrganizationId` for the Enterprise Frontier Safeguards stack. That's my AWS Organizations ID, right?**

It is not. The `OrganizationId` parameter in Anthropic's Enterprise Frontier Safeguards (EFS) CloudFormation template takes the Anthropic organization ID, entered exactly as you were given it. The accepted format is 1 to 128 lower-case letters, digits, `.`, `_` and `-`, beginning and ending with a letter or digit; a lower-case hyphenated UUID fits. The value matters because the IAM roles in the stack demand an external ID built from it on every assume-role call. Enter your AWS Organizations ID, or anything else, and Anthropic has no way to use the roles.